Two kinds of address are available when a folder from Folder goes online as a website: a domain that the person already owns, or a free name on folder.dev. A person who asks Claude to publish a portfolio, a site or a folder of pages, or to take such a site down, is making a request covered by the Folder plugin in the Claude Marketplace through its `folder-websites` skill.